`.messages(JsonMissing.of())` on a `MessageCreateParams` builder in the Anthropic Java SDK yields a Messages request that has no `messages` field. `JsonMissing.of()` is the value that forcibly omits a required parameter, so `build()` completes:

```java
import com.anthropic.core.JsonMissing;
import com.anthropic.models.messages.MessageCreateParams;
import com.anthropic.models.messages.Model;

MessageCreateParams params = MessageCreateParams.builder()
    .maxTokens(1024L)
    .model(Model.CLAUDE_OPUS_5_6)
    .messages(JsonMissing.of())
    .build();
```

The object is useful only as an illustration, because neither way of sending it succeeds. Passed to `create()`, it gets an error back from the Claude API. Passed to `createStreaming()`, it causes that method to throw an exception for the omitted `messages`.